**`replayed: true` on stream deltas**

`replayed: true` can appear on a delta, an incremental piece of a content block, when you stream with Resumable Messages, a Claude Platform beta. Handle display and assembly separately. In the display, skip a delta with `replayed: true` if you already showed that output. When you build the block, use every delta, whether it is marked as replayed or not.